**Worked example: fitting a 1512x982 screen for an earlier-tier model in Python**

A Python application drives Claude's computer use tool on a 1512x982 display. Its model predates Claude Opus 4.7, so screenshots may measure at most 1,568 pixels on the long edge and roughly 1.15 megapixels in total. One scale factor has to satisfy both constraints:

```python
import math

screen_width, screen_height = 1512, 982


def get_scale_factor(width, height):
    long_edge_scale = 1568 / max(width, height)
    total_pixels_scale = math.sqrt(1_150_000 / (width * height))
    return min(1.0, long_edge_scale, total_pixels_scale)


scale = get_scale_factor(screen_width, screen_height)
scaled_width = int(screen_width * scale)
scaled_height = int(screen_height * scale)


def to_screen(x, y):
    return x / scale, y / scale
```

The long edge is already short enough, since 1568 / 1512 is about 1.04. The area is too large: 1512 × 982 is 1,484,784 pixels, and the square root of 1,150,000 / 1,484,784 is about 0.88. The smallest candidate wins, so `scale` is about 0.88 and the image sent is 1330x864. The `1.0` term stops small screens from being enlarged.

Claude answers in the pixel space of that 1330x864 image. A click requested at (440, 220) maps through `to_screen` to approximately (500, 250) on the real display.

A macOS Retina display adds one more step. Its captures use a device pixel ratio of 2, which makes the image twice the resolution of the logical coordinates used for clicking. Either shrink the capture by 2x before sending it, or halve the coordinates that Claude returns before issuing the click.

The resized image goes back as base64 PNG or JPEG. Compressing large screenshots can improve performance, and metadata such as a timestamp or the display state should travel with the image when relevant.